`harvard-edtech/zaccl` is a GitHub repository holding the Zoom App Complete Connection Library. The zoom-apps-sdk skill, which belongs to the partner-built Zoom plugin in anthropics/knowledge-work-plugins, lists it as a community library for Zoom Apps, separate from the official sample repositories published by Zoom. Its address is https://github.com/harvard-edtech/zaccl.